**Q: What will write-spec ask me before drafting? One big questionnaire?**

It should not arrive as one big questionnaire. In its context-gathering step, the write-spec skill of Anthropic's product-management plugin (anthropics/knowledge-work-plugins) tells Claude to be conversational, ask the most important questions first, and fill gaps along the way instead of dumping every question at once. Five topics are covered: the user problem (what it is and who experiences it), target users (which segments are served), success metrics (how you will know it worked), constraints (technical constraints, timeline, regulatory requirements, dependencies), and prior art (whether this was attempted before and whether solutions already exist).